Signing in to other apps with Claude (in beta) does not give an app the content of a user's Claude account. When a Team or Enterprise plan user signs in to an app this way, the app doesn't get their chats, projects, files, or memory. What it does get is an ID, when and how the user last logged in to Claude, and their name and email address if it asks.